Getting an Elastic Cloud organization ready involves several steps: the `elastic` CLI needs its Cloud context and API key configured, a default region has to be established, and then users are invited and given predefined or custom Serverless project roles. In the Elastic plugin for Claude, the skill that carries out this sequence is named cloud-onboarding.